An engineering director at a logistics company has a backlog of features and an old codebase due for migration. She wants an AI tool that does the implementation work while her administrators keep control of what it may do.

Claude Code for Enterprise is Anthropic's coding agent offering for organizations. Developers describe a feature in natural language, and Claude Code writes the code, creates tests and opens pull requests, which Anthropic says lets a team spend its time on decisions instead of implementation. Claude reads the entire codebase, which helps make legacy migrations and cross-file debugging easier to manage.

Administrators set the baseline permissions for Claude Code. Developers can add rules of their own, but the managed rules from the administrators take precedence over them.